**Handling `AgentToolUse` and `AgentMcpToolUse` (Managed Agents, Rust SDK)**

`AgentToolUse` and `AgentMcpToolUse` need action from a Claude Managed Agents (beta) client only when their `evaluated_permission` is `Some(Ask)`. The client then sends `user_tool_confirmation(&call.id, decision)`, where the decision is `BetaManagedAgentsUserToolConfirmationResult::Allow` or `::Deny`. MCP calls add `mcp_server_name`, which can be joined to the tool name for your own `approve` function. That function asks a person or applies your rule, and denies when the run is unattended.

```rust
// Aliases: Event = BetaManagedAgentsStreamSessionEvents,
// Permission = BetaManagedAgentsAgentEvaluatedPermission,
// Decision = BetaManagedAgentsUserToolConfirmationResult,
// UserEvent = BetaManagedAgentsEventParams
Event::AgentMcpToolUse(call) if call.evaluated_permission == Some(Permission::Ask) => {
    let name = format!("{}/{}", call.mcp_server_name, call.name);
    let decision = if approve(&name, &call.input) { Decision::Allow } else { Decision::Deny };
    let reply = UserEvent::user_tool_confirmation(&call.id, decision);
    events.send(EventSendParams::builder().session_id(&session.id).events([reply]).build()).await?;
}
```